A data team at an online retailer reaches Claude through Google Cloud (Anthropic managed). Priya, who handles its tooling, works with `gcloud` every day and wants to see the team's memory stores using those credentials.

The beta List Memory Stores request on Google Cloud (Anthropic managed) goes to `claude.googleapis.com`. Its path names the project, the `global` location and the workspace, then ends in `/invoke/v1/memory_stores`:

```bash
curl https://claude.googleapis.com/v1/projects/$ANTHROPIC_GOOGLE_CLOUD_PROJECT/locations/global/workspaces/$ANTHROPIC_GOOGLE_CLOUD_WORKSPACE_ID/invoke/v1/memory_stores \
    -H 'anthropic-version: 2026-10-21' \
    -H 'anthropic-beta: agent-memory-2026-07-22' \
    -H "Authorization: Bearer $(gcloud auth application-default print-access-token)"
```

Priya sets `ANTHROPIC_GOOGLE_CLOUD_PROJECT` and `ANTHROPIC_GOOGLE_CLOUD_WORKSPACE_ID` before running it. The bearer token is the output of `gcloud auth application-default print-access-token`, and the request also sends the version header `2026-10-21` and the beta header `agent-memory-2026-07-22`.